**`organization_id` is marked optional on the plugin version call. Can I always leave it off?**

Not always. The `organization_id` query parameter of the Get Plugin Version endpoint in the Claude Plugins API, which serves Claude Enterprise organizations, is optional in general, with one exception: a key that has no organization of its own must always pass it.

With such a key, add the parameter to every request, giving the organization's UUID or its `org_`-prefixed ID:

```
GET /v1/organizations/plugins/{plugin_id}/versions/{version}?organization_id={organization_id}
```

A value in neither format returns a 400. An organization that is not a child of the key's parent, or one where the Plugins API is not available, returns a 404.